An exported `ANTHROPIC_API_KEY` outranks every login profile in `ant`, the command-line tool for the Claude API, and so does an exported `ANTHROPIC_AUTH_TOKEN`. A profile is the saved sign-in that `ant auth login` stores on disk. A stale value left in either variable is the most common `ant` authentication trap. From `ant` 2.17.0 there is one exception: a profile passed with `--profile` is not overridden. The CLI writes a note to stderr when a variable overrides a profile, and `ant auth status` reports which credential source won.